A developer runs a screenwriting assistant that keeps long drafts in a prompt cache. Now and then a request is refused, and her code resends the conversation to a second model. Each resend bills the whole cached draft as a fresh cache write, so she pays to cache the same conversation twice.

Claude Platform has a beta feature for this case, called fallback credit. It lets an application retry a refused request on another model, the fallback model, without paying a second time to cache the conversation. She enables it with the beta header `fallback-credit-2026-07-01` on requests to a supported model such as `claude-opus-5-5`. A refusal of such a request can carry a credit token, which the retry redeems. The tokens that the refused request read from its cache are then billed at the fallback model's cache read price, and the credit itself has no charge.